Does the old certificate authority (CA) get revoked when an MCP tunnel in Claude Enterprise switches certificate options? Only if nothing else depends on it, because requests fail when a CA that is in use is revoked. The moment for it is the removal of the first install, the one that the second install replaces. The revocation itself belongs to an Owner, meaning someone with the Owner or Primary Owner role.